Refusing any loss of quality doesn't shrink the list of latency ideas that get tried on a Claude application. Each change that fits is still tested. What the refusal decides is which changes survive, judged by whether their score on the project's eval matches or exceeds today's within normal noise between runs. The `/claude-api latency-optimize` option that behaves this way is "No drop".